Riders of a bike-share app ask a chat assistant where the nearest free dock is. Dock data comes from a remote MCP server (a hosted tool server), and the developer wonders whether giving Claude its address is enough.

The address is half of it. The beta MCP connector on the Claude Messages API (flag `mcp-client-2025-11-20`) requires two parameters together. `mcp_servers` is an array of connection definitions, each with a `type` of `"url"`, a `url`, a `name` and an optional `authorization_token`. `tools` must include an `mcp_toolset` entry that references the server by that name.

```json
{
  "mcp_servers": [
    {"type": "url", "url": "https://example/sse", "name": "docks", "authorization_token": "<token>"}
  ],
  "tools": [
    {"type": "mcp_toolset", "mcp_server_name": "docks"}
  ]
}
```

If the dock server needs no token, the developer leaves `authorization_token` out, but both `mcp_servers` and the toolset entry stay.